The Claude Agent SDK is a key component of the agentic engine at Parcha, a company that builds compliance products for banks and fintechs. With it, according to Anthropic's case study, Parcha's engineers shifted to building tools and LLM (large language model) applications that solve real problems while strengthening regulatory programs. The team said that earlier, a significant part of its energy went to edge cases and rigid workflows, which solved the problem for most current customers but were very hard to generalize.